**Which event should my Managed Agents listener watch for refusals?**

*I'm building a listener for a Managed Agents session's event stream. If a safety check blocks what the agent is writing, is there a dedicated event I subscribe to?*

Watch `session.status_idle`. When a safety classifier stops a response in Managed Agents, the turn ends and the session goes idle, and that idle event carries the refusal information.

Read two fields on it, `stop_reason.type` and `stop_details.type`, and count the turn as refused when either equals `"refusal"`. One field isn't enough, since a refused turn may show `"end_turn"` as its `stop_reason.type` or have `null` for `stop_details`. This behavior is always on, covers all models and is in beta on the Claude API and Claude Platform on AWS.